A second sync is part of deploying a Claude Enterprise MCP tunnel on Argo CD when you supply your own certificate authority through **Your own CA**. Its purpose is to prevent later setup runs from handing live pods a certificate that the tunnel won't trust. The first sync needs the opposite setting, so values reused from elsewhere with `true` must be switched to `false` for it. The chart value in both cases is `setup.skip`, which ends up as `setup.skip: true` for the second sync.